Local format validation is a check that a client runs on its own credential before contacting a server, such as a CLI confirming that its key starts with `sk-`. In a Claude Managed Agents sandbox, this check can fail for an `environment_variable` vault credential. The variable holds an opaque placeholder, and the real key is substituted only at egress, outside the sandbox. The client inspects the placeholder, finds the wrong format, and may fail at startup without sending anything.